`DELETE FROM store_config`, piped into `psql`, removes the restored key that signs workers' tokens in a Docker Compose deployment of self-hosted Claude Managed Agents. Use it if you replaced that key after taking the backup. Run it in the old Compose directory, which belongs to the release that the backup came from:

```bash
echo "DELETE FROM store_config WHERE key = 'worker_token_key';" \
  | docker compose exec -T postgres sh -c 'psql -U "$POSTGRES_USER" -d "$POSTGRES_DB"'
```

The server then creates a new key when it starts.